After a merger, a bus operator's PHP service-notice writer has to reach Claude through the parent company's AWS setup. It currently uses `new Client()` from Anthropic's PHP SDK with Claude Opus 5.5, and the developer wants the exact list of edits.

Two things change for the Messages-API endpoint on Amazon Bedrock. `MantleClient` replaces `Anthropic\Client`, and the model ID takes an `anthropic.` prefix:

```php
use Anthropic\Bedrock\MantleClient;

$client = new MantleClient(awsRegion: 'us-east-1');

$message = $client->messages->create(
    model: 'anthropic.claude-opus-5-5',
    maxTokens: 16000,
    messages: [
        ['role' => 'user', 'content' => 'Write a notice: route 12 is diverted on Sunday.'],
    ],
);
```

`MantleClient` reads AWS credentials from the environment, which needs `composer require aws/aws-sdk-php`. Model choice is narrower on this client, since Claude Opus 5.6, Claude Sonnet 5.6, Claude Fable 5.2 and Claude Mythos 5.2 aren't on it.